`build-mcp-server`, a skill in Anthropic's mcp-server-dev plugin, maps what a Model Context Protocol (MCP) server connects to onto a likely deployment. A cloud API (SaaS, REST, GraphQL) points to a remote HTTP server. A local process, filesystem or desktop app points to MCPB or local stdio, where MCPB is a local server packaged with its runtime. Hardware, OS-level APIs or user-specific state point to MCPB. A server with nothing external, only pure logic or computation, can go either way and defaults to remote.